**Launch checklist for a Claude moderation filter (Python SDK)**

Run through these items before a content moderation system on the Claude API goes to production.

**1. Clean comments are handled.** When Claude returns a JSON verdict with `violation`, `categories` and `explanation`, read the Boolean first. Anthropic's example takes the other two fields only when it is true, and otherwise falls back to an empty list and `None`. Here `assessment` is the parsed JSON:

```python
contains_violation = assessment["violation"]
violated_categories = assessment.get("categories", []) if contains_violation else []
explanation = assessment.get("explanation") if contains_violation else None
```

**2. Users learn why.** Whenever input is blocked or a response is flagged, show feedback that is informative and constructive: the reason, and how to reword the message appropriately. The `explanation` value above can provide it.

**3. Routing is decided.** A system that has Claude assign risk levels in place of a single verdict can filter content automatically or queue comments for human review according to the level. One possible policy blocks high-risk queries outright and refers users with many medium-risk queries to a reviewer.

**4. Flags are tracked.** Keep a record of the types of content being flagged. That record reveals trends and shows where the system could improve.

**5. Evaluation is scheduled.** Assess performance regularly with metrics such as precision (the share of flagged items that deserved the flag) and recall (the share of violating items that were caught). Use the results to refine the moderation prompts, keywords and assessment criteria in repeated rounds.